`iss` and `aud` each hold an issuer URL in a Claude Managed Agents workload authorization grant (a short-lived agent JWT, in beta by request), but the URLs differ. `iss` must exactly match a customer issuer that you stored, meaning the Anthropic URL for the organization running the agents. `aud` must be exactly your authorization server's own issuer URL, as a string or as the sole item of an array. These claims show both:

```json
{
  "iss": "https://identity.anthropic.com/issuers/iss_abcdefghijklmnopqrstuv",
  "aud": ["https://auth.example.com"]
}
```